Web hosting and video creation both turn up in the Creative content category of Anthropic's "Powered by Claude" directory, which collects businesses that use Claude. The video entry, built around AI-driven editing, templates and automated workflows, is InVideo. The hosting entry is Hostinger, whose listing names an AI-powered service called Hostinger Horizons and describes its offerings as designed to make creating an online presence fast, affordable and accessible.